Premium customers of a 3D-printing service get their part files reviewed in a run that uses a different model from the saved agent. The developer assumed the effort level chosen on that agent would come along, and a teammate questioned it during code review.

The teammate is right. In Claude Managed Agents (beta), a session created with `agent_with_overrides` replaces the agent's `model` object in full when it supplies `model`. The agent's `effort` sits inside that object, so it isn't carried over, and the session runs at the override model's default effort level. To choose a level, set `effort` inside the override's own `model` object:

```python
session = client.beta.sessions.create(
    agent={
        "type": "agent_with_overrides",
        "id": agent.id,
        "model": {"id": "claude-opus-5-6", "effort": premium_effort},
    },
    environment_id=environment.id,
)
```

`premium_effort` is the application's own Python variable. A level the model doesn't support returns a 400 error.